Authentication and retries carry over to undocumented endpoints when the call is made through the Anthropic Ruby SDK's client, the same `Anthropic::Client` used for ordinary Claude API calls. The developer describes the call by its HTTP method, path, query parameters, headers and body:

```ruby
anthropic = Anthropic::Client.new
response = anthropic.request(
  method: :post,
  path: '/undocumented/endpoint',
  query: {"dog": "woof"},
  headers: {"useful-header": "interesting-value"},
  body: {"hello": "world"}
)
```

The method that accepts those pieces and sends them is `anthropic.request`.